The buyer-list skill of Anthropic's Investment Banking plugin (anthropics/financial-services) ends with two deliverables. One is an Excel workbook containing a strategic buyers tab and a financial sponsors tab, each sorted by tier, along with contact mapping for Tier 1 buyers and summary statistics giving total buyers by tier and by type. The other is a one-page buyer universe summary for the engagement letter or pitch.